A closed Safety Case in Enterprise Frontier Safeguards (beta) is final. The Safety Case, Anthropic's request that your team investigate a set of messages, doesn't reopen once its file in your Case bucket shows `status.type` as `closed`. Anthropic also ignores any response file, the JSON report of your findings under `review-responses/`, that you write after the closing.